In early August 2026, a security architect at a publishing group updates his map of the channels through which employees can move data. Next to Claude Code he has a native inline control listed. Next to chat and Claude Cowork he has none, and he wonders whether he overlooked something.

He had not. Until August 5, 2026, native inline enforcement was limited to Claude Code's client-side hooks. On that date Anthropic launched inference hooks, inline data loss prevention (DLP) for Claude Enterprise, in beta. Anthropic said that security teams require every channel where employees can move sensitive data to pass through an inspection point their team controls, and it presented inference hooks as closing the gap. The inspection point is the organization's own DLP server, which allows or blocks prompts and tool call responses before they reach Claude.